**Q: I have a Code tab session in Claude Desktop that I haven't touched in a month. Will the app clean up its Git worktree while it sits idle? I also made a few worktrees myself under `.claude/worktrees`.**

Idle time alone won't remove it. Claude Desktop v2.16120.0 (2026-09-29) changed worktree cleanup in the Code tab so that a session's worktree, its separate checkout of the repository, is kept until the session is archived, however long the session sits idle. Archiving is the point at which that guarantee ends. Your own worktrees are safe too: under the same change, worktrees that you or the Claude Code CLI create under `.claude/worktrees` are never removed by the app.